# Worked example: reanalyzing the yeast study GSE110004

The GEO/SRA acquisition guide in the nextflow-development skill of Anthropic's bio-research plugin closes its workflow with a four-step reanalysis of GSE110004, a yeast RNA-seq study.

**Step 1** retrieves the study information and sample groups:

```bash
python scripts/sra_geo_fetch.py info GSE110004
```

**Step 2** downloads the FASTQ read files. The script pulls them from ENA, which the guide describes as faster than SRA. The `-i` flag, recommended when a study has multiple data types, opens a numbered menu that lists each group's sample count, GSM range and size, with [0] to download everything. The example selects [1], the paired-end RNA-Seq samples.

```bash
python scripts/sra_geo_fetch.py download GSE110004 -o ./fastq -i
```

**Step 3** builds the samplesheet, the input file for nf-core:

```bash
python scripts/sra_geo_fetch.py samplesheet GSE110004 \
    --fastq-dir ./fastq \
    -o samplesheet.csv
```

Besides writing the file in the format that the target pipeline requires, this command displays a suggested genome reference and a suggested nf-core command.

**Step 4** runs nf-core/rnaseq, continuing with the skill's main SKILL.md workflow:

```bash
nextflow run nf-core/rnaseq \
    --input samplesheet.csv \
    --outdir results \
    --genome R64-1-1 \
    -profile docker
```

The `--genome` value follows from the organism. R64-1-1 is the skill's suggestion for Saccharomyces cerevisiae (yeast S288C). A human study would instead be offered GRCh38, a mouse study GRCm39 and a rat study Rnor_6.0, according to the mapping in `scripts/config/genomes.yaml`.